A backup of what Claude remembers about you, or a copy to carry to a different AI service, takes the form of a local file on your computer. You fill it by pasting in your memory text, taken from Claude's memory settings or from a chat where you asked, "Write out your memories of me verbatim, exactly as they appear in your memory." This copy-and-paste process is how you export memory from Claude.